**Q: If I write just `mcp.example.com` in `mcp.allowed_hostnames`, self-hosted Claude Managed Agents assumes 443, right? Also, our new MCP host is private.**

It doesn't assume 443. An entry without a port allows every port, so name each port you use, as in `mcp.example.com:443`. When you set up workload authorization grants (beta), check all entries for this, including ones you added earlier.

For the new private host, if you control its DNS records, also list its name under `mcp.private_hostnames`. That setting takes the name with the port left out, so the host would appear there as `mcp.example.com` while its `mcp.allowed_hostnames` entry names the port.